**How to Deploy a Managed-Agent Template from anthropics/financial-services**

This procedure is for a platform team that wants to run one of Anthropic's financial-services agents on Claude Managed Agents, behind the firm's own workflow engine. Analysts can get the same agent by installing it as a Claude Cowork plugin.

1. **Pick a directory in `managed-agent-cookbooks`.** Each one is a deploy manifest. It points to the canonical system prompt and skills of the matching plugin, so both surfaces draw on a single source of truth.

2. **Read the two companion files.** The per-agent README covers the security tier and handoffs, and each template also ships with `steering-examples.json`.

3. **Review `agent.yaml`.** The manifest uses the real `POST /v1/agents` field names, plus a few conveniences that the deploy script resolves:
   - `system: {file: ..., append: "..."}` becomes the inlined file contents followed by the appended text.
   - `system: {text: "..."}` becomes that text as a plain string.
   - `skills: [{from_plugin: ../../plugins/agent-plugins/<slug>}]` uploads every `skills/*` under that directory, giving `{type: custom, skill_id: ...}` entries.
   - `skills: [{path: ../../...}]` becomes `[{type: custom, skill_id: <uploaded-id>}]`.
   - `callable_agents: [{manifest: ./subagents/x.yaml}]` becomes `[{type: agent, id: <created-id>, version: latest}]`.

4. **Run the deploy script** from `managed-agent-cookbooks`, replacing `<slug>` with the template's name:

```
../scripts/deploy-managed-agent.sh <slug>
```

The script does three things. It uploads the skills, it creates the leaf workers (the subagents that the top-level agent calls), and it sends the resolved config to `POST /v1/agents`.